**Geospatial work through AI tools already in use**

Enterprise teams that need to analyze spatial data, visualize it, or develop geospatial applications can reach those capabilities through the AI tools their organization already has in place. That is the claim made for the Agentic GIS (geographic information system) platform from CARTO in its Claude marketplace listing. The entry appears under the name CARTO, with the description "The Agentic GIS Platform".